**MCP servers and Claude's context window**

Every Model Context Protocol (MCP) server connected to Claude Code occupies some of Claude's context window. The cause is that each server's tool names and server instructions are loaded into every session. Removing the servers you no longer use keeps that space free. For a server registered as `claude-code-docs`, the removal command is:

```bash
claude mcp remove claude-code-docs
```